You upgraded a stdio MCP (Model Context Protocol) server, yet Claude Code still connects to it with the handshake from before revision 2026-07-28. The value `auto` exists for this case, but skip it in a session that uses channels, the MCP servers that push messages into a session, since `auto` can stop those messages. For the opposite need, ending Claude Code's questions to servers about that revision, use `legacy`. Neither value moves a server off the earlier handshake in compatibility mode, started with `MCP_SDK_GENERATION=v1`. Both belong to the `MCP_PROTOCOL_NEGOTIATION` environment variable:

```
MCP_PROTOCOL_NEGOTIATION=auto
```